**Q: I've run content calendars for years, and I assume that when a long run of captions is drafted in one go, the later ones start to sound generic. Does Anthropic's small-business plugin treat that as a known problem?**

It does, under the name caption voice drift. The plugin's social-content-engine skill warns that when 12–20 captions are drafted in one pass, the early ones follow the brief's voice markers while later ones tend to slip into generic marketing copy, and that owners notice immediately. Its example uses a brief asking for "warm, conversational." Post 1 matches it, but Post 10 reads "Elevate your ambiance with our artisanal fragrance collection.", which the skill labels corporate drift.